Reviewing a pull request, platform administrator Ingrid notices that a job creating customer verification links now targets `claude.googleapis.com` but still sends the team's Anthropic API key. The author changed the address and left the credential alone.

The job calls Create Action URL, from the beta user profiles API, which makes a link sending a user profile's end customer to the Verification Portal. The credential depends on where the request goes. On Google Cloud (Anthropic managed), the bearer token comes from the `gcloud` command:

```bash
-H "Authorization: Bearer $(gcloud auth application-default print-access-token)"
```

The direct Claude API at `api.anthropic.com` takes the API key instead:

```bash
-H "Authorization: Bearer $ANTHROPIC_API_KEY"
```

Both use the `Authorization` header with the `Bearer` scheme, which makes the mismatch easy to overlook. Ingrid asks the author to switch to the `gcloud` form.